A transit authority splits its planning staff into a new organization inside its Claude for Government tenant. Devon, who administers it, hears from a planner that colleagues in the older organizations were offered an import from the web app, while she sees no such offer.

The feature in question is the Claude for Government Web import. Release 2026.12.04.1 changed new organizations to start with this import turned on, in tenants that already use it. One exception applies: the import does not start turned on when the tenant's members came from more than one organization in the web app. Devon's tenant brought people over from two web app organizations, so his new organization falls under that exception. When members aren't offered the import, the fix is to ask Anthropic to turn it on, and Devon sends that request.